# Troubleshooting `GET /v1/organizations/analytics/cost_report`

This entry covers the Claude API's legacy cost report, available on a Claude Enterprise plan with a `read:analytics` API key. Its recommended replacement for new integrations is `GET /v1/organizations/analytics/cost`.

**The start date is not usable.** Check `starting_at`, the required, inclusive start of the range. It has to be RFC 3339 with a timezone, for example `2026-03-01T00:00:00Z`. Anything before 2026-01-01T00:00:00Z is out of bounds. The first page adds another rule: the UTC day of `starting_at` may trail the current UTC day by no more than 456 days.

**Grouped rows add up to less than the ungrouped total.** Each time bucket returns only its top 100 groups and has no remainder row. If the `group_by[]` dimension has more than 100 distinct values, some groups are absent. Omitting `group_by[]` yields one total per bucket.

**A Slack user filter finds nothing.** `claude_tag_user_ids[]` applies to Claude Tag (Claude in Slack) and takes Slack IDs such as `U0123ABCDEF`. A claude.ai user ID is the wrong kind of identifier. The filter also skips usage that is not Claude Tag and Claude Tag usage not tied to a single user.

**A group member's cost is missing.** `rbac_group_ids[]` matches on membership as of the UTC day the usage occurred, and belonging to any listed group is enough. Usage with no group attribution never matches. Valid values are tagged IDs (`rbac_group_...`) or bare group UUIDs.

**`global` and `us` together miss some cost.** `inference_geos[]` has a third value, `not_available`, which matches rows whose inference region is unset. Request `group_by[]=inference_geo` to see values per region.